A design studio's lone programmer, Andre, built a Model Context Protocol (MCP) server in Rust that resizes artwork. The illustrators who will use it have never compiled anything, and walking each of them through setting up a programming language has already eaten two mornings.

Andre should list the server in the MCP Registry (currently in preview) as an MCPB package. MCPB distributes a prebuilt binary through GitHub or GitLab Releases, so end users need no toolchain. He selects it with `"registryType": "mcpb"` in `server.json`, the file that describes the server to the registry.

The alternative for Rust authors, `"registryType": "cargo"`, ships source via crates.io and requires every user to have the Rust toolchain (`rustup`) to run `cargo install`. Both paths are supported, but when the priority is "no Rust toolchain required," MCPB is the right choice over Cargo.